**Q: I'm new to the regulatory-legal plugin in claude-for-legal. When a new compliance gap lands in the tracker, how does the person responsible for it find out?**

The plugin's gap-surfacer skill tells Claude to send the gap owner a Slack direct message after ingesting the gap, provided Slack MCP (the Slack connection) is available and the tracker entry has `owner_slack` set. Nothing goes out on its own. Claude previews the message to you, waits for an explicit yes, and only then sends it. Afterwards it sets `notified: true` on that entry in `gap-tracker.yaml`. When Slack MCP is not available, the status report notes that the owner notification was not sent and flags it for manual follow-up.